A team with services in Python, TypeScript and Java may want each one to send its Claude requests with an HTTP client the team supplies. All three Anthropic SDKs allow this, and in each the replacement is set at the moment the SDK client is created. Only the name changes from language to language. The Python service sets `http_client`, the TypeScript service sets `fetch`, and the Java service uses `ClientOptions.builder().httpClient()`. Supplying a custom HTTP client doesn't bypass any middleware (request and response interceptors) registered on the SDK client.